A graduate student's field-trip assistant prints Claude's reasoning on the first call, but the reasoning comes back as empty text after the tool has run. Her second request left out the `display` setting she used the first time.

On Claude Sonnet 5.5, `display` defaults to `"omitted"`, which returns thinking blocks with empty text, while `"summarized"` returns a summary of the reasoning. The Claude Cookbook notebook "Extended thinking with tool use" repeats the first request's thinking configuration and tools when it sends tool results back through the Anthropic Python SDK:

```python
MODEL_NAME = "claude-sonnet-5-5"
MAX_TOKENS = 16000
EFFORT = "xhigh"

response = client.messages.create(
    model=MODEL_NAME,
    max_tokens=MAX_TOKENS,
    thinking={"type": "adaptive", "display": "summarized"},
    output_config={"effort": EFFORT},
    tools=tools,
    messages=full_conversation,
)
```

Only `messages` differs: `full_conversation` now holds the user message, the unchanged assistant turn and the tool results. Thinking tokens count toward `max_tokens`, so she should leave headroom there.